# Change request with reviewer notes: retiring two plugins

**Organization type:** Claude Enterprise. **Tooling:** Plugins API, Python SDK, Enterprise Admin API key.

**Requested:** Let the pipeline's script call `client.organization.plugins.delete(...)` on an organization-owned plugin, Sales Toolkit, and on a member's older copy of a similar tool.

**Note 1, access.** The request lists a key with `read:plugins`. That scope covers `retrieve` (`GET /v1/organizations/plugins/{plugin_id}`). The `update` and `delete` methods use `POST` and `DELETE` on the same path and require `write:plugins`.

**Note 2, Sales Toolkit: automatic delete refused.** The plugin's `created_by` is an `api_actor` with one of the pipeline's `api_key_id` values, which passes. On the second page of its versions list, however, one version has `created_by` equal to `null`. A single failing version rules out a scripted delete, because the delete would also permanently remove versions that other people added.

**Note 3, approved alternative.** Withhold Sales Toolkit reversibly. First set the organization-wide installation setting to `not_available`. Then fetch `GET /v1/organizations/plugins/{plugin_id}/installation_settings`; the sales group has its own setting, which overrides the organization-wide value for its members, so remove it or set it to `not_available`. Make one write at a time. If the plugin is already in a Claude Tag Bundle, these steps will not stop it from loading there. Removing the organization-wide setting later restores the marketplace default. A delete would discard the installation settings altogether.

**Note 4, the member's plugin: sent back for a human decision.** The pipeline did not create it, and plugins that members or administrators add in claude.ai appear in the same inventory. This API cannot withhold a member-owned plugin reversibly. It can only delete it, provided the marketplace is `manual`, even if the member has left. The shares are withdrawn and the owner loses the plugin too.